**`endUserAttribution`**

`endUserAttribution` is a configuration key of Claude Desktop on third-party (3P). Setting it to `false` removes the `enduser.id` identity, meaning the signed-in user's identity, from both the app and the OpenTelemetry export. The key does not control `process.owner`, the resource attribute that holds the operating-system login name, which is always present. A static `enduser.id` set in `otlpResourceAttributes` is also still sent when the key is `false`.